A crossword publisher's Python script exits as soon as Claude replies without calling a tool. Often that reply is "The grid is being filled now," and the finished puzzle is never delivered.

The grid filler is an async tool call on the Claude Messages API: it got a `tool_result` with `status: "running"`, and its outcome follows later. Claude can end its turn in the meantime, with a `stop_reason` of `end_turn`, and that doesn't end the work.

Anthropic's example Python async tool loop checks for running calls before it quits. With none running, `end_turn` ends the loop. With one running, the loop waits up to 30 minutes for a call to finish and then sends the late results in a new `user` message. It ends only if nothing finishes in that time. The limit is the application's own choice and should be longer than the slowest tool takes.